The script that tries out a warehouse inventory agent does things in the right order: it starts listening, then sends its request. Even so, some runs lose the first bit of output.

Opening a stream and being connected are separate moments. For a Claude Managed Agents (beta) session, `ant beta:sessions:events stream` in Anthropic's `ant` CLI delivers only events emitted after the stream opens, and it prints nothing when it connects. The script has no ready signal to wait for, so an event sent too soon can still be missed.

The interactive shell loop (`ant` 2.14.1 or later, with `jq` for reading events) places a short pause between the two steps:

```sh
exec {stream}< <(ant beta:sessions:events stream --session-id "$SID" --format jsonl)
sleep 1
ant beta:sessions:events send --session-id "$SID" \
  --event '{type: user.message, content: [{type: text, text: "Summarize stock levels"}]}'
```

The `sleep 1` gives the stream a moment to connect.